# Worked Example: Creating a Skill on Claude Platform on AWS

Priya uses Claude Platform on AWS and wants to upload a Skill whose SKILL.md frontmatter has the `name` `meeting-summary`. She sets `AWS_REGION`, `ANTHROPIC_AWS_API_KEY` and `ANTHROPIC_AWS_WORKSPACE_ID`, then sends a multipart POST to the Create Skill endpoint. The key is a bearer token, and the workspace ID has its own header.

```bash
curl https://aws-external-anthropic.$AWS_REGION.api.aws/v1/skills \
    -H 'Content-Type: multipart/form-data' \
    -H 'anthropic-version: 2026-10-21' \
    -H "Authorization: Bearer $ANTHROPIC_AWS_API_KEY" \
    -H "anthropic-workspace-id: $ANTHROPIC_AWS_WORKSPACE_ID" \
    -F 'files[]=@/path/to/file'
```

**First attempt.** The response has status 503, and `error.details.error_code` reads `cmek_context_unavailable`. That code means the request was refused because her workspace's encryption settings could not be read. The advised response is to retry in a few minutes, so she waits and runs the same command again.

**Second attempt.** This time a Skill object comes back. She checks its fields in turn. `type` is `"skill"`, as it is for every Skill. `id` identifies the Skill, `source` describes where it came from, and `created_at` and `updated_at` are ISO 8601 date-time timestamps.

Priya sent no `display_name`, yet the object has one, since an omitted label is derived from the frontmatter `name`. Had she wanted a different label, she could have passed the optional parameter, a string or null, limited to a single line and 255 characters. The label is not unique, so another Skill could share it.

The object also has a `latest_version_id`, although the Skill is brand new. Every Skill holds at least one Skill Version, so the field is never missing. It gives the ID of the newest version, the one that `latest` references resolve to.